**Is a successful session create proof that my worker is healthy?**

*I'm building a smoke test for self-hosted Claude Managed Agents. It creates a session, has the agent call one MCP tool, and passes if both succeed.*

That test passes with no worker running at all. On a self-hosted server, sessions start even without a worker, and MCP and web tools don't need one. The gap shows only at the first call that needs a worker, where the session stalls with no error.

Make the test trigger a call that does need a worker, and treat a stall as a failure, since no error will arrive to fail on. In normal operation, keep a worker polling each environment.